**A comment says PR Steward hasn't started**

If pull requests get a comment that PR Steward hasn't started, check whether your Claude organization's default environment is self-hosted and no environment has been chosen for PR Steward. In that situation PR Steward, which works on review feedback, failing checks, and merge conflicts in pull requests, needs an explicit choice. Open **Organization settings > Claude Ship** and look for **Where it runs**. There you can pick the self-hosted default itself or any other environment you want PR Steward to use.